A university administrator set `chatTabEnabled` and `coworkTabEnabled` to `false` last year. After updating the lab machines, he finds that students can message Claude from the home screen, as if those settings didn't exist.

In Claude Desktop on third-party (3P), Unified Claude decides whether users have Chat. It is on by default in current versions, and it combines chats and tasks into one experience. Setting `desktopHome` to `off` turns Unified Claude off, and users then don't have the Claude tab. In both states, Claude Desktop ignores `chatTabEnabled`, `chatAdvancedFileAnalysisEnabled` and `coworkTabEnabled`.

To remove the Claude tab, the administrator sets `desktopHome` to `off`. `chatTabEnabled` and `chatAdvancedFileAnalysisEnabled` control Chat where `desktopHome` is unset and Unified Claude is off, for example in some earlier versions of Claude Desktop.